`.inputTokens()` yields the result of a token count in the Claude Java SDK as a `long`. It is called on the object returned by `client.messages().countTokens(...)`. That method has its own params type, `com.anthropic.models.messages.MessageCountTokensParams`, whose builder is given a model through `.model(...)` and a message through `.addUserMessage(...)`.

```java
import com.anthropic.models.messages.MessageCountTokensParams;

long tokens = client.messages().countTokens(
    MessageCountTokensParams.builder()
        .model("claude-opus-5-6")
        .addUserMessage("Hello")
        .build()
).inputTokens();
```